**Allowing WSL sessions on a managed Claude Desktop device**

Once a profile or policy for Claude Desktop is on a Windows device, sessions in Windows Subsystem for Linux (WSL) are refused, even if that policy keeps the user's local configuration. An administrator who wants those sessions to work has to opt in at the machine level, by setting `disableWslSessions` to `false` in machine policy (`HKLM`). Putting the same `false` value in a per-user setting has no effect, because the app disregards it there.